Building a custom MCP (Model Context Protocol) server securely is the purpose that one plugin in the Claude marketplace states for itself. In that listing's account the servers are custom ones, and the place where they are built is Tines. The plugin goes by the same name, Tines, and the claim about secure building comes from its page on claude.com.